A paralegal at a consumer electronics company is comparing a patent figure of a speaker housing with a competitor's product. Part of the figure is drawn with dashes and part with continuous strokes, and she wonders whether the difference means anything.

It decides what the patent claims. As the infringement-triage skill in the ip-legal plugin of Anthropic's claude-for-legal repository explains, design patents use solid lines for claimed features and broken lines for unclaimed environmental context. For that reason the skill has Claude flag whether the alleged copying is in claimed (solid-line) or unclaimed (broken-line) territory. If the competitor's resemblance lies in the dashed portion of her figure, it lies in unclaimed context.

To make this check possible, the skill asks for all the patent figures, including any broken-line disclaimers. The result is a flag for an attorney, since the skill does not assess infringement.